**Decision Guide: Auto or Fixed Model Controls in Claude Enterprise?**

Auto, the model router that entered beta for Claude Enterprise on December 14, 2026, chooses among Claude Haiku 5.5, Sonnet 5.5, and Opus 5.5. Organizations can use it in place of controls such as defaulting everyone to a smaller model or restricting access to frontier models. These questions frame the choice.

**Do your controls block work that needs more capability?** Anthropic's case for the router is that a single default or restricted frontier access can keep employees from a more capable model when their work calls for one. Auto is designed to give complex work a stronger model and to keep simple work from using more than it needs.

**Is lower cost the goal?** Anthropic says Auto isn't designed to cost less than those controls. Its purpose is to help direct frontier model spend to the work that benefits most.

**What is your default today?** In Anthropic's testing, Auto was roughly cost neutral overall, with results varying by organization. Those that had defaulted to smaller models, like Sonnet or Haiku, tended to pay slightly more afterward.

**What does your work look like?** According to Anthropic, more complex work may bring more Opus usage, and simpler work more Sonnet and Haiku.

**Must your limits stay in force?** Enabling Auto overrides model and effort limits for Haiku 5.5, Sonnet 5.5, and Opus 5.5 in the unified Claude experience (chat and Cowork together). Limits on other models, including Fable, don't change.

**Is user training a burden?** Dan Powell, Head of Platform at Tourplan, said the router removes a decision that Tourplan would otherwise have to train every user on.